# Worked example: a staging deployment with the Claude Code Base Action

A team wants Claude Code to deploy an application to staging from GitHub Actions, using the Claude Code Base Action on Node.js 20. The step involves two kinds of environment variables, which go in different places.

```yaml
- name: Deploy with custom environment
  uses: anthropics/claude-code-base-action@beta
  env:
    NODE_VERSION: "20.x"
  with:
    prompt: "Deploy the application to the staging environment"
    settings: |
      {
        "env": {
          "ENVIRONMENT": "staging",
          "API_BASE_URL": "https://api-staging.example.com",
          "DATABASE_URL": "${{ secrets.STAGING_DB_URL }}",
          "DEBUG": "true",
          "LOG_LEVEL": "debug"
        }
      }
    claude_args: '--allowedTools "Bash(git:*),Read,Glob,Grep"'
    anthropic_api_key: ${{ secrets.ANTHROPIC_API_KEY }}
```

The outer `env` block configures the action. `NODE_VERSION` picks the Node.js version, which would be '18.x' if the variable were left out. If the project has lock files, the team could also enable Node.js dependency caching with the `use_node_cache` input, which is `'false'` by default.

The inner `env` object, nested in `settings`, carries custom variables to Claude Code. They are available throughout the Claude Code session and may reference GitHub secrets, as `DATABASE_URL` does.

The instruction is written inline in `prompt`. The team could move it to a file and give that path in `prompt_file`, but it would then remove `prompt`, since the action needs one of the two and not both.

This step leaves `show_full_output` at its default of `'false'`. That input shows the full JSON output and may expose secrets. It is enabled automatically when GitHub Actions debug mode is active, even though the step never sets it.